**`bedrock-runtime`: two traps**

`bedrock-runtime` is an Amazon Bedrock endpoint that serves Claude, and it restricts two features that are otherwise generally available on every Claude platform. The first is automatic prompt caching: a request with a top-level `cache_control` gets a 400, so explicit cache breakpoints are needed there. The second is tool search, a server-side tool, which works through the endpoint's InvokeModel API and does not work through its Converse API.